**Invalid `disableAllHooks` in managed settings**

`disableAllHooks` is an exception to Claude Code's fail-closed rule, under which an unreadable managed key takes its restrictive value (v2.1.282 or later). In managed settings you deploy, an invalid `disableAllHooks` is dropped with a warning. Even a quoted Boolean such as `"true"` is dropped. The reason is that enforcing `true` would also unload your managed hooks. An invalid value that comes from an embedding host, an application that launches Claude Code, can still turn off user, project and local hooks.